A 66% reduction in data abstraction time and a volume of 22,000 surgical cases processed per year are the results that Anthropic's Founder's Playbook reports for one Claude-powered healthcare product. The product is a clinical abstraction platform, and the company that operates it, with Claude powering the work, is Carta Healthcare.